The quick start of Anthropic's `pdf` skill (`skills/pdf/SKILL.md` in anthropics/skills) is built on the Python library pypdf. It imports `PdfReader` and `PdfWriter`, opens a file with `PdfReader("document.pdf")`, reports the page count with `len(reader.pages)`, and gathers the text by calling `page.extract_text()` on every page in `reader.pages`.

```python
from pypdf import PdfReader, PdfWriter

# Read a PDF
reader = PdfReader("document.pdf")
print(f"Pages: {len(reader.pages)}")

# Extract text
text = ""
for page in reader.pages:
    text += page.extract_text()
```